**`remote.defaultEnvironmentId` with an `env_` ID**

`remote.defaultEnvironmentId` sets the default cloud environment for Claude Code cloud sessions created from the CLI. An Anthropic-hosted environment ID, which starts with `env_`, can go in any settings file: user, project, local, or managed. It follows the standard settings precedence, so a value in a repository's project settings (`.claude/settings.json`) overrides your user-level pick in `~/.claude/settings.json`. Self-hosted IDs starting with `ccpool_` are treated differently and are ignored in project and local settings.